**The call themes prompt for Claude Cowork**

The suggested prompt for extracting call themes in Claude Cowork, used with Cowork pointed at a folder of transcripts, is:

```
Read every transcript in this folder and cluster what customers are saying into themes. For each theme give me the count, the best one-line quote, and which accounts said it. Write the one-page themes brief to the folder for product and marketing.
```

It has Cowork read all the transcripts, group them into themes with evidence, and save a one-page brief in the same folder.